**A pairing session: registering an EFS key and hitting a 401**

Priya and Tomás were setting up Enterprise Frontier Safeguards (EFS, in beta) for their platform on Google Cloud, using the Anthropic Python SDK. Their Cloud KMS key existed and the EFS key service already had access to it.

Tomás reached for the organization's Console Admin API key. Priya stopped him: that kind of key can't save EFS buckets or keys. These Admin API calls need admin access through the `ant` CLI.

```bash
unset ANTHROPIC_API_KEY
ant auth login --profile admin --admin
export ANTHROPIC_AUTH_TOKEN=$(ant auth print-credentials \
  --profile admin --access-token)
```

With the token exported, the client took no arguments:

```python
client = anthropic.Anthropic()

external_key = client.organization.external_keys.create(
    display_name="efs-google-cloud-us",
    provider_config={
        "type": "gcp",
        "key_name": "projects/KEY_PROJECT_ID/locations/LOCATION/keyRings/KEY_RING/cryptoKeys/KEY",
    },
)
print(external_key.id)
```

"That `ekey_` value is the one to keep," Priya said. It went into the `external_key_ids` map when they saved their bucket and key through the data controls API.

Anthropic's check of each bucket and key usually takes about half an hour, so they took a break. On returning, Tomás asked for the settings:

```python
controls = client.beta.organization.providers.google.projects.data_controls.retrieve(
    project_number
)
print(controls)
```

The call returned a 401 error, and he wondered whether the check had failed. Priya pointed out that the admin token is short-lived and that the remedy for a 401 is to run the `export` command again. A failed check has a different remedy: the response names the problem, and the platform fixes it and saves the settings once more. They re-exported the token, reran the script, and kept retrieving until the bucket and the key both showed `active`.